The Claude API won't archive a service account that a federation rule still targets. This matters the day someone renames a CI identity such as `research-ci` in a configuration for the Anthropic Terraform provider, because a new name means a new account and the old one has to go. To prepare for that, give any `anthropic_service_account` referenced by an `anthropic_federation_rule` the block `lifecycle { create_before_destroy = true }`.